`predefined_agents` accepts file paths in an `ant apply` agent file from `ant` CLI version 1.40.0 onward, under either `multiagent.subagents` or `multiagent.workflows`. A lead Claude API agent uses this to name another agent file as its subagent. In `agents/lead.md`, the path `./reviewer.md` points to the reviewer in the same directory:

```markdown
---
name: Engineering lead
model: claude-opus-5-6
multiagent:
  type: multiagent_20261001
  subagents:
    type: enabled
    predefined_agents:
      - ./reviewer.md
---

You coordinate engineering work. Delegate code review to the reviewer.
```